Priya runs operations for a regional freight company and has spent weeks refining the instructions she gives an agent built on Claude in Microsoft Foundry hosted on Azure. The wording is as good as she can make it, yet the agent still falls short of what she wants. She wonders what comes after prompt polishing.

The webinar "Claude in Microsoft Foundry: Tool Integrations in Practice" starts from that problem. Its premise is that "a single well-crafted prompt only gets an agent so far," and it shows how to take agents further with the tool integrations available for Claude in Microsoft Foundry hosted on Azure. The session builds workflows from scratch and covers the setup choices that matter most and how to get them right from the start. Because it is available on demand, Priya can watch it when her schedule allows.